Before a weekend coding workshop, an instructor named Marcus is listing everything his container configuration brings along, and he wonders whether the piece that installs Anthropic's coding CLI also touches the students' editor. It has one editor-related item. The piece is the `claude-code` Dev Container Feature from the GitHub repository anthropics/devcontainer-features, a component added through `devcontainer.json` that installs the Claude Code CLI globally. Under Customizations, its README has a heading for VS Code Extensions, and the single extension named there is `anthropic.claude-code`. That extension is the only customization the README lists. Marcus can note both the CLI and the `anthropic.claude-code` extension against this entry in his configuration:

```json
"features": {
    "ghcr.io/anthropics/devcontainer-features/claude-code:1": {}
}
```